# Specification: a script that syncs credentials into a Claude Managed Agents vault

Our team keeps a list of the credentials that each agent should have. This script compares the list with a Claude Managed Agents vault, the platform's credential store, and applies the differences. It handles both MCP credentials and environment-variable credentials.

**Rule 1: count before writing.** A vault holds at most 20 credentials, and the limit covers every credential type. The script refuses a list with more than 20 entries for one vault and asks the author to split it.

**Rule 2: classify each difference by field.**

| Field that differs | Action |
|---|---|
| Secret value | Update in place |
| `display_name` | Update in place |
| `mcp_server_url` | Archive, then create |
| `secret_name` | Archive, then create |
| `token_endpoint` | Archive, then create |
| `client_id` | Archive, then create |

The last four rows exist because the platform fixes those fields at creation.

**Rule 3: archive first when the key stays the same.** A credential's key is its `mcp_server_url` or its `secret_name`. Suppose only `client_id` changes for an MCP credential. The replacement needs the same `mcp_server_url`, which the old credential still occupies. Archiving frees that key, so the archive step has to precede the create step.

**Rule 4: confirm that the secret is on hand before archiving.** Archiving purges the secret from the vault. The script stops if it has no value to give the replacement credential.